**We store Access Transparency events with parsed timestamps, and our recomputed leaf hashes don't always match. What format does the log expect?**

Check how you render the timestamps back to text. Leaves in the Claude Compliance API's transparency log (beta) take string values byte for byte as the Activity Feed served them, including `created_at`, `accessed_at`, and `reason_code`. A timestamp rebuilt from another representation has to reproduce the served text exactly:

- Both use RFC 3339 in UTC with a `Z` suffix.
- `created_at` has no fractional digits if its microseconds are zero, and exactly six otherwise.
- `accessed_at` has zero, three, six, or nine fractional digits, whichever is shortest while preserving its nanoseconds exactly.

Half a second therefore renders as `.500000` in `created_at` and `.500` in `accessed_at`. Keeping the original strings avoids re-deriving them.